**Q: What evidence backs Binder Gauntlet's advice to start with just one GPU and one session?**

The Binder Gauntlet guide points to Anthropic's September 2026 research post on biomolecular modeling, which tested this setup. As the guide describes it, a single Claude model, whose version the guide does not name, worked with no sub-agents. It was given one NVIDIA H200, 24 hours of wall time, accelerated tool builds, a prompt of about 1,100 words and a reference sheet for the installed tools. The post reported in silico binding scores comparable to those of an earlier campaign that could use sub-agents and about 100 times as many GPU hours. The guide adds a caution: "These are predictor scores, not laboratory results."